`messages.stream` in the Anthropic Python SDK streams a Claude reply. It is opened in a `with` statement, and the resulting `stream` object exposes `text_stream`, which yields pieces of text as they arrive. Appending every piece to a string rebuilds the full response. This example follows the Claude Cookbook's ElevenLabs voice assistant notebook, where `transcription.text` is the transcribed user speech and the model is `claude-haiku-5-5` at low effort:

```python
claude_full_response = ""
with anthropic_client.messages.stream(
    model="claude-haiku-5-5",
    max_tokens=1000,
    output_config={"effort": "low"},
    messages=[{"role": "user", "content": transcription.text}],
) as stream:
    for text in stream.text_stream:
        claude_full_response += text
```